**Worked example: condensing a 300,000-word manuscript with Claude Opus 4.8**

A publisher wants an abridged edition of a long historical manuscript, about 200K tokens in length, produced in one request.

**Step 1: does the input fit?** Claude Opus 4.8 has a context window of 1M tokens. It uses the current tokenizer, introduced with Claude Opus 4.7, on which 1M tokens is roughly 555k words or 2.5M Unicode characters. The manuscript therefore comes to about 300,000 ÷ 555,000 × 1M ≈ 541K tokens. An editor who used the ratio of models before Claude Opus 4.7 (about 750k words per 1M tokens) would have guessed 400K tokens and underestimated the bill. Scanned maps could be sent too, since Claude Opus 4.8 accepts images alongside text, but the result is text only. This estimate leaves them out.

**Step 2: does the output fit?** The synchronous Messages API caps Claude Opus 4.8 at 128K output tokens, which is too few. The job goes to the Message Batches API with the beta header `output-300k-2026-03-24`, which raises the cap to 300K.

**Step 3: what does it cost?** Base rates are $5 per million input tokens and $25 per million output tokens. Batch API requests are 50% off on both.

| Part | Tokens | Batch rate / MTok | Cost |
| :-- | :-- | :-- | :-- |
| Input | 541K | $2.50 | about $1.35 |
| Output | 200K | $12.50 | $2.50 |
| Total | | | about $3.85 |

**Step 4: what about caching?** This estimate uses no prompt caching. If editors later query the same manuscript with caching, the listed Claude Opus 4.8 rates per million tokens are $6.25 for a 5-minute cache write, $10 for a 1-hour cache write and $0.50 for a cache read.